Do people outside your company use Claude through something you built on Azure? If those customers get Claude through your product on Claude in Microsoft Foundry, the Verification Portal's **Link account** steps aren't meant for that Azure subscription, so don't follow them. What gets linked in this case is your Foundry organization, and the linking is carried out by your Anthropic account team.